WhatsApp reminder bots, AI image generators and custom search engines are among the applications that came out of one Claude-powered development platform. Anthropic's case study lists them to show the variety of apps created once web development became more accessible. The platform they were made on is Lazy AI, where users build apps by writing conversational prompts.